Anthropic SDK middleware is code that runs before the HTTP client sends a request and after it receives the response. It is intended for cross-cutting concerns, meaning work that applies across many API calls. Examples include logging, custom retries, request annotation, and sending a request that Claude declined to a fallback model.